Access denied: a developer on an escape-room booking bot made a role called `anthropic-efs-viewer` so that she could look inside the bucket holding her Claude workspace's safety data, and the bucket turns it away. The name is the problem.

With customer-owned storage on Amazon S3 for Enterprise Frontier Safeguards (EFS, in beta), the setup file writes a bucket policy that refuses every IAM role whose name starts with `anthropic-efs-`. The only exceptions are the roles that belong to that setup.

She needs a role without that string. Keep `anthropic-efs-` out of both the names and the paths of your own roles, including whichever role deploys the CloudFormation or Terraform file.